# Lecture notes: representing text versus ranking it

Voyage AI by MongoDB is a third-party provider that developers on Claude Platform can use for retrieval work. Its catalog divides into embedding models and rerankers, and the two do different jobs.

## Embedding models produce representations

An embedding model converts text into a text embedding, which is a numerical representation of that text. Numbers can be compared, so embeddings let software measure semantic similarity, the closeness in meaning between two texts. A recipe site could use that measure for search or for recommendations, and a log-monitoring tool could use it for anomaly detection.

Voyage AI's embedding models come in four varieties:

- general-purpose
- multimodal
- contextualized
- domain-specific

## Rerankers produce an order

A reranker's input is one query and a list of documents. Its output is those documents, ranked by how relevant they are to the query. The method to call is `rerank()`. On the recipe site, the query might be "quick vegetarian dinner" and the list might be a few dozen candidate recipes.

| Reranker | Positioning | Previous generation |
| --- | --- | --- |
| `rerank-3` | Highest accuracy, recommended for most applications | `rerank-2.5` |
| `rerank-3-lite` | Optimized for latency and cost | `rerank-2.5-lite` |

Context length does not separate these four models, since every one of them handles 32,000 tokens. The choice between the two newer rerankers turns on priorities: `rerank-3` is the recommendation for most applications, and `rerank-3-lite` suits a project in which latency and cost matter most.